**A mentoring conversation about a growing Claude API bill (TypeScript SDK)**

**Junior:** Our quiz generator sends one textbook chapter, roughly 50KB, in the `system` prompt of every call to `claude-opus-5-6`. Is there a cheaper way?

**Senior:** With `@anthropic-ai/sdk` you have two cost strategies to think about. One is prompt caching, for context that repeats. The other is token counting, done before a request goes out. A large chapter resent on each call is the situation that caching is meant for.

**Junior:** How much work is it to enable?

**Senior:** The simplest route is automatic caching. Add one parameter at the top level of your `client.messages.create` call:

```typescript
cache_control: { type: "ephemeral" },
```

The Claude API then caches the last cacheable block in the request.

**Junior:** So every call drops by 90%?

**Senior:** No, for three reasons. Your opening request pays full price, and only the ones after it are cheaper. The reduction touches the cached part of the request and nothing else. And while the saving is around 90%, each model has its own cache-read price, so don't write that percentage down as a rule for all of them.

**Junior:** Where does token counting fit, if caching does the saving?

**Senior:** It gives you information ahead of time. `client.messages.countTokens` tells you the number of input tokens in a request you haven't sent yet, and from that count you can estimate the input cost. If a teacher uploads an unusually long chapter, you learn its size first and can decide whether to proceed.

**Junior:** Then I cache what repeats, and I count what I'm unsure about.

**Senior:** Yes, and nothing stops the quiz generator from doing both.